anthropics/cwc-long-running-agents is a repository that ships the same underlying primitives as Claude Code's built-in `/goal` command, which has a separate fast model check a completion condition after every turn. The repo delivers those primitives as short, readable hooks and a subagent. A developer can open them, see how each mechanism works, and assemble a harness tuned to a particular project. Its README recommends trying both the in-product features and a custom harness to find out which fits one's workflow.